Claude Cowork loads the connectors, skills, and plugins that are enabled for your claude.ai account, and it syncs them when a session starts. It doesn't read `~/.claude`, the directory that the Claude Code CLI uses on your machine. A skill or plugin that lives only in `~/.claude` is therefore unavailable to Cowork until you add it through **Customize** in the Claude sidebar, or through **Plugins** or **Explore** if your sidebar shows one of those instead.